A training coordinator at an architecture studio wants to know how many colleagues touched a drawing-review plugin last month. She added up thirty daily headcounts and got a number larger than the staff. Her figures came from Get Plugin Usage in the Claude API (`GET /v1/organizations/analytics/plugins`, `read:analytics` scope), and the field she summed was `distinct_user_count`.

For a single day, `distinct_user_count` is the number of different users with recorded install or invocation activity for the plugin. Someone who installed it and never ran it still counts. Adding days counts returning people repeatedly. A request with `starting_date` and `ending_date` switches to date-range mode, where the field is recomputed as an exact distinct count over the whole window and is never a sum of daily values. She should remember that the result includes install-only users.